Traffic determines how quickly Claude Platform organization webhooks (beta) report a change in a customer-managed encryption key. At roughly one Messages API request per minute in every workspace that uses the key, the usual figure is 30 minutes; with less traffic, delivery takes longer. A disabled key or removed access typically yields `external_key.failed` within that half hour, possibly while requests still succeed. A key that works again typically yields `external_key.recovered` about half an hour later.